**The `resource_arn` field**

`resource_arn` holds the ARN (Amazon Resource Name) of a memory store in the response of List Memory Stores (Amazon Bedrock), a beta Claude API endpoint. It identifies the memory store itself and is not the ARN of an IAM role. The value never changes and is at most 512 characters long. For a store that was created without an ARN, the field is null.